`stop_reason` is the value in a Messages API response that reports why the model stopped, as in `stop_reason: "max_tokens"`. Code written for Claude Haiku 3.5 or Claude Haiku 3 needs to cover two more values once it calls Claude Haiku 5.5:

```text
stop_reason: "refusal"
stop_reason: "model_context_window_exceeded"
```

Handling both is one of the extra migration steps for these two starting models, applied after all the changes required for a migration from Claude Haiku 4.5.